**Security engineer here. Can I treat the Mobile app restriction as a hard technical barrier?**

No, treat it as policy. The Mobile app restriction setting on Claude's Team and Enterprise plans is a policy control aimed at the official Claude apps. It wasn't designed to stop a modified app or a custom client. A restriction may also fail to apply for a short time during a service disruption.

For stronger enforcement, layer it with other measures: SSO, device management, and IP allowlisting, which is in public beta and available on Enterprise plans.